**Q: Code review question. Which stop reasons should a handler treat as "don't trust this JSON" when we use structured outputs on the Claude API?**

There are three, and `stop_reason` should be checked before any parsing happens.

- `"refusal"`: Claude declined for safety reasons, and the output may not match your schema.
- `"max_tokens"`: the output may be incomplete. Increase `max_tokens`.
- `"schema_enforcement_failed"`: the output never matched the schema. This value applies to Claude Opus 5.6 and Claude Sonnet 5.6.

A Python guard placed ahead of the parser covers all three:

```python
UNUSABLE = {"refusal", "max_tokens", "schema_enforcement_failed"}
if response.stop_reason in UNUSABLE:
    raise ValueError(response.stop_reason)
```

Structured outputs make a response valid and parseable when it finishes normally, and these values mark the responses that did not.